**Q: We run the Claude apps gateway behind readiness checks. Can `/readyz` tolerate a short Postgres blip instead of going unready?**

It can, through `readiness_grace_seconds` in the `store` block of `gateway.yaml`. The value is how many seconds the gateway's `/readyz` endpoint keeps reporting ready after Postgres stops answering. By default it's `0`, meaning no grace period. You can set any whole number from `0` to `3600`, and the gateway server must be running Claude Code v2.1.282 or later.

```yaml
store:
  postgres_url: ${POSTGRES_URL}
  readiness_grace_seconds: 30
```

With that example setting, `/readyz` continues to report ready for 30 seconds after the database goes quiet. The gateway's "Outage behavior" guidance covers how to pick a value.